**Post-mortem outline: a Claude app scored higher and the result did not hold**

Suppose a team tunes the prompt of a Claude-powered app against an eval, announces a gain, and later finds a larger bill and a smaller improvement. Four causes deserve a look, in any order.

**The objective left cost out.** An optimizer improves what was registered as its goal and nothing else. In one measured search, a climb that tracked only quality pushed cost per deliverable up by 75%. When the aim is lower cost subject to quality, three adoption gates serve as the objective and are written into the plan sign-off: a quality band around the incumbent configuration, a cost margin, and evidence that the predicted mechanism occurred.

**The announced score came from the split that chose the winners.** A split used to pick the best candidate each round is a selection set, whatever its name, including "test". Scores normally shrink from train to holdout, so the headline belongs to confirm runs registered in advance.

**The grader was never audited.** Re-grading once reduced a claimed win of +9 points to +3. Cases that failed in every round are the place to start: examine the grader before writing more prompt content for them.

**Nobody can show what served the requests.** Check whether the model id was recorded from the API response or merely copied from the config, whether each case has usage fields, and whether the eval surface reports those fields at all. Check also for auto-retry scoring that awards a pass on either attempt, which should have been disabled. A run that lacks these wiring receipts does not count as evidence.

The figures above come from particular measured searches, so re-measure on the app's own eval.